**Run Deployment Now, Pause Deployment and Unpause Deployment (Claude API beta)**

Run Deployment Now, Pause Deployment and Unpause Deployment are action endpoints in the Claude API beta. All three are `POST` requests to a subpath of a deployment, which `{deployment_id}` identifies. The `/run` subpath runs the deployment immediately, `/pause` pauses it, and `/unpause` takes it out of the paused state.

```
POST /v1/deployments/{deployment_id}/run
POST /v1/deployments/{deployment_id}/pause
POST /v1/deployments/{deployment_id}/unpause
```